In-house counsel at a software group with a parent company and three subsidiaries is reading a contributor agreement and wants to know who exactly the signing party is. In the Individual Contributor License Agreement (CLA) v2.2 for Anthropic's Claude for Financial Advisors project, Section 1 defines "You" (or "Your") as the copyright owner, or the legal entity authorized by the copyright owner, that is making the agreement with Anthropic. For legal entities, the definition reaches further. The entity making a Contribution and all other entities that control it, are controlled by it, or are under common control with it are considered a single Contributor. If the parent controls all three subsidiaries and one subsidiary contributes, the agreement treats the parent and the three subsidiaries together as one Contributor.